A data engineer named Yuki spends her afternoons shuttling text. She runs a query in a database console in her browser, copies the rows, and pastes them into Claude Code. When Claude finishes, she carries the summary over to Slack by hand.

Repeatedly copying data from a browser tab Claude can't see is the signal to connect that system as an MCP server. MCP is the Claude Code extension that connects Claude to external services and tools, and it is the fit whenever a task needs external data or external actions. Querying a database, posting to Slack, and controlling a browser are all examples.

For Yuki, the database is the data side and Slack is the action side. With each one connected through MCP, Claude can query the database and post the summary to Slack itself.